**How to locate suspect parts with the ncr-writeup skill**

Containment in a nonconformance report (NCR) depends on knowing where every suspect part physically is. The ncr-writeup skill, part of Anthropic's Claude for Manufacturing plugin, sets out this procedure for Claude.

1. **Open the consolidated workbook first.** On-hand quantity comes from the `inventory` tab, which holds one row per part per location. Parts still at the machine come from `production_output`.

2. **Go to shipment records for anything that has left the plant.** In-transit and at-customer quantities do not appear on `inventory`. When the plant's ERP system is connected, Claude uses it for these records.

3. **Handle a missing `inventory` tab as missing data.** An absent tab does not mean that nothing is on hand. Claude asks about each location in turn, or reads the ERP or an inventory export, and records every answer as unverified until it is confirmed.

4. **Give each of the five containment locations an entry.** This applies even where the quantity is zero. A reader who sees a location left out takes it to mean "none there", when the truth may be "not checked". The skill states the distinction as `checked: false` is not `qty: 0`.

5. **Put the customer side first when recommending containment.** The order is always the same:

```
installed_at_customer
at_customer
in_transit
wip_at_machine
finished_goods
```

The skill's reason for this order is that parts already built into a customer's product are the escape, meaning nonconforming parts that have reached the customer, and a contractual clock is running on them. Parts sitting on the plant's own shelf, it says, can wait an hour.